**I review a lot of software agreements, and I keep seeing the capitalized word "Providers" in Anthropic's consumer terms. Whom did the 2024 revision put under that label?**

In the update that took effect on April 15, 2024, Anthropic revised the definition of "Providers" in its Consumer Terms of Service to include four groups: Anthropic's affiliates, its licensors, its distributors, and its service providers.

The definition matters because of a related clarification in the same update. Anthropic stated that its Providers are intended third-party beneficiaries of specified disclaimers and limitations of liability. For the precise defining language, read the full updated Terms of Service, as Anthropic encouraged users to do when it summarized these changes.